When documentation is too thin to show whether a patent claim element is met, Claude is told not to fill the gap by extrapolating from similar products. The element gets the label `needs-evidence` instead, which signals that the answer can't be told from the material available. Anthropic's litigation-legal plugin calls this the "No silent supplement" rule, and it closes the Map step of the `/claim-chart` skill's patent workflow.